A legal-drafting software company resells Claude through Amazon Bedrock, and a law firm it serves wants retained prompts and responses kept in storage the firm controls. The engineers are unsure who should build that storage and where it belongs.

Enterprise Frontier Safeguards (EFS) fits this request. For the models it covers, EFS keeps retained data in customer-controlled storage, which on Bedrock means an S3 bucket and a KMS key. The software company is the platform, and the law firm is its end customer. Either party can hold the bucket and key for an eligible end customer, and whichever one holds them also creates them, following AWS's bucket and key instructions.

Location matters. Each EFS end customer gets a Bedrock project of their own, and the bucket and key go in the Region where that project will be created. A project planned for `us-east-1` needs its bucket and key in `us-east-1`.